The MCP Registry, currently in preview, does not support private Model Context Protocol (MCP) servers, meaning servers that only a narrow set of users can access. Examples include a server on a private network like `mcp.acme-corp.internal` and a server installed from a private package registry:

```
npx -y @acme/mcp --registry https://artifactory.acme-corp.internal/npm
```

The recommended approach for publishing such servers is to host your own private MCP registry and add them to it.